Checking incoming webhook requests is one part of securing a Zoom Team Chat integration. The recommended approach is to use the verification mechanism that Zoom provides for Team Chat subscriptions. This advice comes from `concepts/security.md`, the security best practices page in the team-chat skill of the Zoom plugin, a partner-built Claude plugin published in the anthropics/knowledge-work-plugins repository on GitHub.